**Output token details for Agent tool calls**

The details of output tokens for an Agent tool call became visible in that call's result with release 0.3.228 of the Claude Agent SDK for TypeScript, which started passing them through. Agent tool results have the type `AgentOutput`. Within such a result, the details are found inside the `usage` object, at the path `usage.output_tokens_details`.